An engineer building a product-description generator for an online shop counted the tokens in each visible reply and compared them with the bill. The numbers never agreed, and he suspected a bug.

When Claude uses thinking, its reasoning before the answer, the Claude API's `usage.output_tokens` field is the number billed for the response. It includes the full thinking, so it doesn't match the text he can see. The field `usage.output_tokens_details.thinking_tokens` reports the part of that total that went to thinking.

```json
{
  "usage": {
    "input_tokens": 64,
    "output_tokens": 505,
    "output_tokens_details": {
      "thinking_tokens": 163
    }
  }
}
```

Here 505 output tokens are billed, and 163 of them were thinking. The 163 are already inside the 505, so adding the two would double count. He should log `output_tokens` for cost and `thinking_tokens` for the breakdown.